**Q: What changed for auto mode's classifier and denials in Claude Code 2.1.281?**

Two improvements in Claude Code 2.1.281 touch auto mode, the mode in which a permission classifier can deny actions.

The first concerns resumed sessions. After a session is resumed in a new process, the permission classifier can now reuse its earlier prompt cache instead of rewriting it.

The second concerns the message delivered when auto mode denies an action. Claude Code 2.1.281 improved that denial message so that Claude treats a denial as covering the outcome, not only the exact command that was refused.